**`claude mcp remove` and saved sign-ins**

`claude mcp remove` is the Claude Code command for removing an MCP (Model Context Protocol) server. Version 2.1.359, released on January 5, 2027, added a warning for the case where the command can't delete the sign-in that was saved for that server. A locked macOS keychain is the example that the release notes gave of a situation in which the deletion fails.

```
claude mcp remove
```